**Q: I wrote out fifteen duties for our new hire, things like "help with scheduling" and "help with vendor calls." Would Anthropic's job-post-builder skill want all of them in the ad?**

No, its guidance calls for far fewer. The Job Post Structure Guide, which the job-post-builder skill in Anthropic's Small Business plugin tells Claude to follow, makes What You'll Do a bulleted list of 4–7 items. It says to avoid exhaustive laundry lists and to prioritize the 4–7 things that matter most. Your phrasing also conflicts with the guide: bullets should use action verbs, and each one should start with what the person will own, not what they will help with. A duty written as "help with scheduling" would need to be reframed around ownership or left off the list.